**My hex MD5 never equals the `Content-MD5` header on chat file downloads. What encoding is that header in?**

Base64. On a file content response from the Claude Enterprise Compliance API, `Content-MD5` is the MD5 digest of the served bytes, base64-encoded as RFC 1864 specifies. Encode your own digest the same way before comparing. In Python, with `data` holding the downloaded bytes:

```python
import base64, hashlib

expected = base64.b64encode(hashlib.md5(data).digest()).decode()
```

Two other headers on that response are worth knowing. `Transfer-Encoding: chunked` is always set, so your client reads the body as a stream. `Content-Type` reports the MIME type recorded for the stored content. For a document that claude.ai stored as extracted text, that value can still name the original document format, so don't use it to identify what the bytes are.